**The life of a sign-in app, stage by stage**

An app that offers signing in with Claude on Claude Platform passes through five stages.

**Before registration.** The developer reads the terms. The feature is a Beta Service: prerelease software covered by the developer's agreement with Anthropic (the Commercial Terms of Service, for example) and the Service Specific Terms. It might not be suitable for production use, and endpoints, parameters and behavior can change while the beta runs. The developer also needs a Claude Console organization on the first-party Claude API (`api.anthropic.com`).

**Registration.** The product is registered as an OAuth app and receives a client ID. This happens once, because the developer's connector in Claude and the developer's app or website both use the same registration.

**Testing.** Every new app begins here. Its test users can sign in, and nobody else can.

**Publication.** To admit other people, the developer publishes the app, and Anthropic reviews it. The organization requirement on the developer doesn't carry over to users. A person needs no Claude organization for a sign-in that asks only for an account identifier, email address and name. The exception is an app limited to the developer's organization.

**Ongoing access.** Each sign-in gives the app a signed ID token with the details that the user approved. An app that wants further ID tokens later, for instance to confirm that the user's access hasn't ended, asks for offline access. A sign-in made with offline access produces a sign-in connection. The developer can end that connection, and so can the user.